`source.client`, `reason`, `sensitivity_labels` and `content` each have a fallback that an Inference hooks AI security server (Claude Enterprise only) applies when Anthropic sends it something unrecognized in a frame:

- A new `source.client` value is handled as `null`.
- An unrecognized `reason` value is handled as `null`.
- A `sensitivity_labels` object of unknown `type` is handled as `not_checked`.
- A `content` object of unknown `type` is handled as `not_sent`.